**Notion parent types**

`data_source_id`, `database_id`, `page_id`, `block_id` and `workspace` are the five parent types listed in the Notion API reference of the notion-api skill, part of Anthropic's claude-tag-plugins repository. A parent object states where a Notion object sits. It has a `type` key naming one of the five, plus a second key with that same name holding the value:

```json
{"type": "data_source_id", "data_source_id": "..."}
{"type": "database_id", "database_id": "..."}
{"type": "page_id", "page_id": "..."}
{"type": "block_id", "block_id": "..."}
{"type": "workspace", "workspace": true}
```